**`_meta["anthropic/chart"]` on MCP text blocks**

`_meta["anthropic/chart"]` is a key on MCP (Model Context Protocol) text blocks that Claude Code 2.1.359 added on January 5, 2027. An MCP server could use it to send data for Claude to chart without adding that data to the tool's output. Charts themselves reached more places in the same version: the terminal and VS Code on Bedrock and Vertex AI, and WSL terminals.

```
_meta["anthropic/chart"]
```